The helper `jsonSchemaOutputFormat()` lets `parse()` in the Claude TypeScript SDK accept a plain JSON schema with no Zod installation. Through structured outputs, the Claude API returns a response that conforms to that schema. One difference from `zodOutputFormat()` matters: this helper doesn't validate the response, so a value that violates a constraint the API doesn't support, `minimum` for example, is not caught.

```typescript
import { jsonSchemaOutputFormat } from "@anthropic-ai/sdk/helpers/json-schema";

const response = await client.messages.parse({
  model: "claude-opus-5-6",
  max_tokens: 1024,
  messages: [{ role: "user", content: "Extract the key information from this email: ..." }],
  output_config: { format: jsonSchemaOutputFormat(schema) }
});
```